Lab technicians upload sensor readings to a water-quality app, where Claude cleans the numbers with code and saves a chart. On long jobs that need a second request to finish, the cleaned file from the first half is no longer there.

These jobs use the code execution tool, a server tool that the Claude API runs itself. A long-running turn might stop with `stop_reason` set to `pause_turn`, and with code execution the response includes a `container`. The continuation request should send that container's ID back. When the ID is omitted, the request runs in a new container, and files from earlier in the turn are lost.

So the app's resume step carries three things: the paused response passed back as-is in `messages`, the same tools as before, and the ID read from the paused response's `container`.